**Carrying old sampling settings over to Claude Sonnet 5**

Settings such as `temperature` 0.2 or `top_k` 40 draw a 400 error from Claude Sonnet 5 on Claude API version `2023-06-01`. Setting `top_p` to 1 fails as well, even though the field is described as allowing 0.99 or more; that mismatch holds across Claude 4.7 and later models. For those models and Claude Mythos Preview, the accepted values are `temperature` 1 and `top_p` 0.99, with `top_k` not accepted at all.